Code that adjusted how a Sonnet model sampled its output needed review before pointing at `claude-sonnet-5`. From its launch on June 30, 2026, Claude Sonnet 5 answered such tuning with a 400 error, one of three migration behavior changes. Only non-default values triggered the error. The Claude API fields to search for in existing requests were `top_k`, `top_p` and `temperature`.